Market analysts at a small firm need Claude to read public articles, but their administrator does not want commands to have open network access.

In Claude Desktop on 3P (third-party deployments), a limited entry in `allowedEgressHosts` opens any public page to web fetch in tasks and chats:

```json
[
  {"host": "*", "tools": ["WebFetch"]},
  {"host": "none.invalid"}
]
```

The second line has a purpose. When the list contains no plain entry, everything else is treated as unset, unless `none.invalid` is added. Older apps and Claude Code in the terminal see such a limited list as empty or unset.

Web fetch refuses private addresses, although behind a proxy the proxy can make that decision. The administrator should also remember that in Code, web fetch is not limited to this list.